**Decision guide: which model should do delegated reading in a Managed Agents session?**

A multiagent session in Claude Managed Agents (beta) has a coordinator agent and a roster, the list of agents it can delegate to. The questions below help decide what belongs on that list.

*Is this the first version of the agent?* Use a roster holding only `{"type": "self"}`. The agent delegating to itself is the minimal useful arrangement and the recommended place to begin. Cheaper workers are the second step.

*What does the delegated work consist of?* For research, it is largely searching, reading and extracting. Such work consumes many input tokens and calls for little hard reasoning, which makes it a good fit for a less expensive model. The large model then keeps its tokens for planning, checking and synthesis, and the small one handles the bulk of the reading.

*Which smaller model?* Choose Claude Haiku 5.5 (`claude-haiku-5-5`) for a reading-heavy worker. Move to Claude Sonnet 5.6 if the worker has to exercise more judgment.

*How is the worker added?* Create it as a second agent on that smaller current-generation model. Write it a narrow `system` prompt, give it only the tools the job requires, and put it in the coordinator's roster beside the self entry. In the Python SDK, where `worker` is the agent just created, the roster in the `subagents` block reads:

```python
"predefined_agents": [worker.id, {"type": "self"}]
```

*Does the saving really show up on the bill?* An entry in the roster merely points to another agent. The worker executes with its own `model`, `system` and `tools`, and its tokens are charged at the rates of its own model, so reading done by a Claude Haiku 5.5 worker is billed as Claude Haiku 5.5.